**Routines and headless mode in Claude Code**

Routines and headless mode are two ways to automate repeat work with Claude Code. A routine is a scheduled prompt that runs on Anthropic infrastructure. Headless mode is the option to drop to when a job needs your own pipeline. The Claude Academy course Claude Code in Action teaches both under automating repeat work.